**Reading values from `tags`**

`tags`, written `Tags` in C# and Go, stays `null` on every row of a Usage and Cost Analytics API report unless the request groups by a tag. That empty state is `None` in Python, `nil` in Ruby and Go, and `Optional.empty()` in Java. When the request does group by a tag, look up the value with the tag key as it's stored, which is the spelling that rows show. With another spelling, every row seems to have no value. Project tag reports are in beta (header `analytics-usage-cost-2026-08-24`).